**Q: My RNA and ATAC counts are in two separate .h5ad files. I assume that's workable for MultiVI as long as I line the cells up first?**

Yes. MuData is the recommended format in the MultiVI reference of the scvi-tools skill in Anthropic's bio-research plugin, but separate AnnData objects are its second option. Load each file with scanpy's `sc.read_h5ad`. The condition is that both objects must contain the same cells in the same order. To get there, intersect the cell names stored in `obs_names` and subset both the RNA object and the ATAC object to that shared set.

```python
adata_rna = sc.read_h5ad("rna.h5ad")
adata_atac = sc.read_h5ad("atac.h5ad")

common_cells = adata_rna.obs_names.intersection(adata_atac.obs_names)
adata_rna = adata_rna[common_cells].copy()
adata_atac = adata_atac[common_cells].copy()
```